Four leftover tasks are scribbled on a sticky note at a bookstore chain, in no particular order. The new deployment for Claude's stock-search tools has just passed its test, and the engineer needs to know what comes first.

Once the second install passes the setup page's tool call test, a certificate option change on an MCP tunnel in Claude Enterprise finishes in this order:

1. Move any added Docker Compose hosts: remove each one and add it again from the second install.
2. Remove the first install, unless it was removed early. An Owner revokes its certificate authority if nothing else uses it.
3. Add back any hosts that were removed earlier, with the second install as their first host.
4. Optionally, on Helm, raise the second install's `gateway.replicaCount` to the first install's value and apply the change.